**Questions and answers: the skills Claude 101 builds**

*What kind of course is Claude 101?*
It is a Claude Academy course about using Claude for everyday work. Its range runs from a first conversation and effective prompting to projects, artifacts, skills, and connected tools.

*What does it teach about prompting?*
Three things. Learners write clear prompts, they refine those prompts when results miss, and they apply the AI Fluency framework to get better outcomes from Claude.

*Which features give Claude context that can be used again?*
Projects and Skills. These are the two features that the course presents for giving Claude reusable context.

*What are the "three shapes of work" in the Claude desktop app?*
They are working turn by turn, handing work off, and building software. One goal of the course is to tell the three apart and to recognize which one a given task calls for.

*Where do Chat, Cowork, and Code come in?*
All three are part of the Claude desktop app, and they fit different kinds of tasks. The course shows how as it goes along.

*Can everyone try all three hands-on?*
Not Cowork. It requires a paid plan (Pro, Max, Ultra, Team, or Enterprise), so a learner on the Free plan can follow the course but cannot try Cowork directly.